A help request about a linked cloud account on Claude Platform, whether it goes to your Anthropic account team or to Anthropic support, should carry three details. State your organization's name, give the ID of the account, and copy the exact message that you got. Linked cloud accounts are AWS accounts, Google Cloud projects, and Azure subscriptions that are linked through the Verification Portal.